**Task-splitting in Anthropic's prompt engineering guide**

Anthropic's "Best practices for prompt engineering for 2026" (November 10, 2025) says that breaking large tasks into smaller, discrete chunks remains valuable even with the improved context awareness of modern models such as Claude 4.x. The reason it gives is not context limitations. Splitting helps the model focus on a very specific set of requirements and scope, and the guide states that a focused task with clear boundaries consistently produces higher quality results than pursuing multiple objectives in a single prompt.